**The `resolution` field and its `decision` type**

`resolution` is a field of the Claude API's `spend_limit_increase_request` object that records how the request was resolved. It is `null` for as long as the request is pending. Its `decision` variant covers every resolution other than automatic approval: an approve or deny call to the API, an admin's action in claude.ai, or an action by Anthropic.

```json
"resolution": {
  "type": "decision"
}
```